**Where a Rust MCP tool states its purpose, input and output**

Every tool in the Rust weather server of the Model Context Protocol (MCP) tutorial, revision 2026-07-28, built on `rmcp`, spells out what it does, what it accepts and what it gives back. The explanation and the shape of the structured result go into the attribute, as `description` and `output_schema = schema_for_output::<...>()`. Arguments arrive as a request struct destructured from `Parameters<...>`. The return type is `Result<CallToolResult, ErrorData>`. The attribute that holds the first two is `#[tool]`:

```rust
#[derive(serde::Deserialize, JsonSchema)]
pub struct MCPForecastRequest {
    /// Latitude of the location.
    latitude: f32,
    /// Longitude of the location.
    longitude: f32,
}

#[tool(description = "Get weather forecast for a location.", output_schema = schema_for_output::<Forecast>())]
async fn get_forecast(&self, Parameters(MCPForecastRequest { latitude, longitude }): Parameters<MCPForecastRequest>) -> Result<CallToolResult, ErrorData> {
    // ...
}
```